Only the organization a user approves is within reach of the tools that Claude gets for the ThunderPhone voice AI platform, ThunderPhone says. That limit applies to every tool without exception, and it sits alongside a sign-in based on the OAuth 2.1 authorization protocol with scoped access. ThunderPhone gives both points as safety features of the ThunderPhone connector in its Claude marketplace listing.